**Q: Our support bot sends one-line replies, and people complain about the pause before anything shows up. Would Claude's fast mode fix that pause?**

No, because that pause is a different metric. The delay before the first token appears is time to first token (TTFT), and fast mode doesn't improve it. Fast mode raises output tokens per second (OTPS), the rate at which text is generated, by up to 2.5x over standard speed on supported models such as Claude Opus 5.5.

So the wait your users notice would remain, and what speeds up is the output that follows it. If part of your product generates longer responses, that is where a higher OTPS matters. Fast mode works with streaming messages, and the gain is most visible when you stream.